**Flash cards: limits, units and shapes in Claude Managed Agents**

An *agent* on these cards is the stored configuration that sessions run from, and a *session* is one stateful interaction with it.

**Front:** How many skills can one agent reference?
**Back:** Up to 500, in the `skills` array, which may be omitted altogether.

**Front:** When is a plain string acceptable for an agent's `model`?
**Back:** Whenever `speed`, `effort` and `inference_geo` are all left unset. The string is simply the Claude model ID, such as `"claude-opus-5-6"`.

**Front:** How is fast mode requested on an agent?
**Back:** With the object form of `model`, `{id, speed?, effort?, inference_geo?}`, and only on a model that has fast mode:

```json
{"id": "claude-opus-5-5", "speed": "fast"}
```

**Front:** A session budget has the amount `"500"`. What is the cap?
**Back:** $5. Session budgets are denominated in dollars, and the amount is written in cents.

**Front:** In what unit is `task_budget` expressed, and where does it live?
**Back:** Tokens. It belongs to the Messages API and is not the same feature as a Managed Agents session budget.

**Front:** Which of the two budgets is binding?
**Back:** The session budget, which is a hard cap that the platform enforces. `task_budget` is only advisory, something the model uses for pacing.

**Front:** What does each budget cover?
**Back:** A session budget covers one Managed Agents session. `task_budget` applies within one agentic loop.